**Can a browser executor return some other kind of content block?**

No. An application that answers Claude's browser calls has a closed set of three content types to work with: written output goes in `text`, pictures go in `image`, and tab information goes in `browser_state`. When the call opened, listed, switched, or closed a tab, the choice narrows to a single `browser_state` block with nothing beside it. Those four calls are named `new_tab`, `list_tabs`, `switch_tab`, and `close_tab`, and both rules govern the member `tool_result` in the Claude API's browser use tool, declared as `browser_toolset_20260801`.